Referenced scripts let an Agent Skill on Claude Platform supply working code without spending context on it. An Agent Skill is a set of instruction files and bundled resources that Claude loads as needed. When an instruction file such as `forms.md` names a script, Claude can execute that script while its source stays outside the context window. Running is the most common way to treat a bundled script, and for most utility scripts it is the preferred one, since it is more reliable and efficient.

```bash
python ./extract_fields.py <input.pdf> <fields.json>
```